**Q: My plugin's eval cases need Claude to edit files and run shell commands, but I can't get that to happen in `claude plugin eval`. How do I give it those tools?**

Grant them with `--allow-tools <tools...>`. In Claude Code's `claude plugin eval` (v2.1.269 or later), this option adds tools beyond the read-only set, such as `Bash`, `Write`, and `Edit`. For tools from one of the plugin's MCP servers, use the pattern `"mcp__plugin_<plugin>_<server>__*"`, filling in the plugin and server names.

```bash
claude plugin eval formatter --allow-tools Bash Write Edit
```

Keep the target (`formatter` here) ahead of `--allow-tools`. A target placed after that option can be read as one more tool name.